Server-side fallback, the beta Claude API feature that retries a refused request on another model, counts some text twice when the response is streamed. Whatever the first model wrote before declining is included in that model's output tokens. The same text is counted again in the input tokens of the fallback model. Each attempt's counts are reported in its own entry of `usage.iterations`.